Computer use, the Claude tool for controlling a desktop through screenshots, mouse, and keyboard, has risks that standard API features don't share, and internet access heightens them. Anthropic suggests several precautions. A dedicated virtual machine or container with minimal privileges guards against direct system attacks or accidents. Withholding sensitive data, such as account login information, helps prevent information theft. An allowlist of domains limits exposure to malicious content.